**Annotated log entry: a declined attempt and its replacement**

Below is the `usage.iterations` array from a Claude API response in which server-side fallback (beta, header `server-side-fallback-2026-07-01`) retried a refused request on another model. `FALLBACK_MODEL_ID` is a placeholder for the model that answered.

```json
[
  {
    "type": "message",
    "model": "claude-fable-5",
    "input_tokens": 535,
    "output_tokens": 0,
    "cache_read_input_tokens": 0,
    "cache_creation_input_tokens": 0
  },
  {
    "type": "fallback_message",
    "model": "FALLBACK_MODEL_ID",
    "input_tokens": 412,
    "output_tokens": 264,
    "cache_read_input_tokens": 0,
    "cache_creation_input_tokens": 0
  }
]
```

**Shape.** Both objects carry the same six fields: `type`, `model`, and four counts for input, output, cache reads and cache creation. Each count describes that one attempt.

**First object.** `claude-fable-5` took in 535 tokens and produced none, under the type `message`. The 535 would be reported whether or not the attempt was charged. To find out, go to the `fallback` block that follows the attempt, read `trigger.category`, and check it against the billed categories, the only ones in which a decline before any output is billed.

**Second object.** The type `fallback_message` marks the answering model, with 412 tokens in and 264 out. The response's top-level `usage` repeats exactly these two numbers and leaves out the 535.

**Cache fields of the second object.** This is where fallback credit becomes visible: tokens appear as cache reads where cache writes would otherwise be. The API applies the credit itself, so there is nothing to request. The credit can be zero, and in this log both cache counts are 0.